A freelance web developer hosts a small bakery's ordering site on Vercel. The latest deployment is misbehaving, and she would like Claude's help looking into it. She wants an integration that comes from Vercel itself.

The Claude marketplace lists a connector named Vercel, described as a way to "Analyze, debug, and manage projects and deployments." Behind that connector is Vercel MCP, which the listing identifies as Vercel's official MCP server. The word "official" settles her question about where the integration comes from, and debugging deployments is one of the three purposes in the description, next to analyzing and managing them.

To set it up, she opens the Vercel listing at https://claude.com/marketplace/plugins/vercel-connector and selects "Add to Claude," which opens in a new tab.